**Your name or initials in the lower left corner (Claude Enterprise)**

The name or initials shown in the lower left corner of Claude let a member of an Enterprise organization check their role. Clicking there displays the role next to the organization's plan type. The role determines what a member can do with seats; for example, Admins and above can reassign members' seat types.